**Total beginner here. I have a long company report and want Claude to answer questions about it with RAG. What do I do with the document first?**

Start by breaking it up. The first step of a retrieval-augmented generation (RAG) pipeline is to split the source document into manageable text chunks, for instance one chunk for a medical research section and another for a software engineering section.

Second, pass each chunk through an embedding model, which converts the text into an embedding: a list of numbers. Claude Academy's "Building with the Claude API" course illustrates this with an imaginary model that returns just two numbers, giving the medical research chunk [0.97, 0.34] and the software engineering chunk [0.30, 0.97].